**Three clocks and an invoice: time intervals in Claude in Microsoft Foundry**

Several facts about operating Claude in Microsoft Foundry are intervals of time. They govern unrelated things, and two of them are the same length, so it helps to lay them side by side.

*One hour, for credentials.* An application can authenticate with a Microsoft Entra ID access token, sent as `Authorization: Bearer {TOKEN}`. Such tokens typically expire after 1 hour. When a request that worked earlier now receives `401 Unauthorized`, confirm that the token is valid and has not run out.

*One hour, for metering.* Usage is denominated in Claude Consumption Units (CCUs), and the meter records it hourly. The billing channel is the Azure Marketplace, so the charge appears on the customer's Azure bill.

*One month, for the invoice.* The metered CCUs are invoiced monthly in arrears, which means that payment follows consumption. A CCU is not a prepaid credit. No CCU balance exists to draw down, and no CCU commitment is made.

*Thirty days, for logs.* Anthropic recommends logging activity on a rolling basis of 30 days or more, so that usage patterns can be understood and potential issues investigated. The figure is a recommended minimum. Azure's logging services are configured within the customer's own Azure subscription, and enabling them gives neither Microsoft nor Anthropic access to content beyond what billing and service operation require.

| Interval | What it applies to |
| --- | --- |
| Typically 1 hour | Lifetime of an Entra ID access token |
| Hourly | Metering of CCU usage |
| Monthly, in arrears | Invoicing on the Azure bill |
| At least 30 days, rolling | Recommended activity logging |